**Deploying `forceLoginMethod` and `forceLoginOrgUUID`**

`forceLoginMethod` and `forceLoginOrgUUID`, the keys that direct Claude Code's login method and organization, should be deployed through device management tooling. Server-managed settings, which an organization distributes from claude.ai, are not enough for this purpose. A developer receives them only after authenticating into the organization, so they cannot redirect a first login. An organization that also distributes server-managed settings should set both keys there as well, and keep doing so until every client runs Claude Code v2.1.299 or later.